At Mei's company, the model gateway exposes a model under an in-house ID. She wants it in Claude Code's model menu so that developers can select it, while the built-in shortcuts keep pointing where they always have.

`ANTHROPIC_CUSTOM_MODEL_OPTION` does this. It takes a model ID and adds it as a custom entry in the `/model` picker, which makes a non-standard or gateway-specific model selectable without replacing the built-in aliases. A companion variable, `ANTHROPIC_CUSTOM_MODEL_OPTION_SUPPORTED_CAPABILITIES`, tells Claude Code what the custom model supports, as a comma-separated list such as `effort,thinking`.

```json
{
  "env": {
    "ANTHROPIC_CUSTOM_MODEL_OPTION": "your-gateway-model-id",
    "ANTHROPIC_CUSTOM_MODEL_OPTION_SUPPORTED_CAPABILITIES": "effort,thinking"
  }
}
```

Mei saves this in the project's `.claude/settings.json`, the file that is checked into source control and applies to everyone working in the project.